**`inferenceGatewayHeaders` replaced by `inferenceCustomHeaders` (Claude Desktop)**

`inferenceGatewayHeaders` became an unrecognized managed configuration key in Claude Desktop v2.37337.1 (2026-10-13). The setting no longer applied, and the deprecation notice no longer appeared. Administrators were directed to `inferenceCustomHeaders` instead. Until that new key was set, Claude Desktop sent no custom inference headers.